Webhook notifications, which the hosted Claude Managed Agents service offers, aren't available on a self-hosted Claude Managed Agents server. Your server sends no webhooks. Two mechanisms take their place: your application follows sessions on the event stream, and your workers poll for work. The event stream on a self-hosted server is the same one that the hosted service uses.